A tech lead has written pages of instructions for Claude Code, including the full release checklist, and finds that Claude doesn't follow all of them. He also runs every job, large or small, with the same permission setting.

Configuring Claude Code splits this into separate tools. CLAUDE.md holds instructions for Claude, and it should be lean so that Claude actually follows it, which means he trims his. Repeated procedures are packaged as skills, so the release checklist becomes a skill. The permission mode is picked to suit each job, so he reconsiders it per task and stops leaving one setting in place. Rules that are non-negotiable are enforced with hooks. The Claude Academy course Claude Code in Action teaches all four configuration skills.